`agent.message` is the event type that carries the agent's text output in a Claude Managed Agents session stream. Its `content` field is a list of blocks. In TypeScript (`@anthropic-ai/sdk`, `beta` namespace), loop over `event.content`, keep the blocks whose `type` is `"text"`, and read `block.text` from each one.

```typescript
for await (const event of stream) {
  if (event.type === "agent.message") {
    for (const block of event.content) {
      if (block.type === "text") {
        process.stdout.write(block.text);
      }
    }
  }
}
```

Here `stream` comes from `client.beta.sessions.events.stream(session.id)`.